**Why a restricted teammate has a few extra tools**

In Claude Code's experimental agent teams (enabled with `CLAUDE_CODE_EXPERIMENTAL_AGENT_TEAMS=1`), a teammate built from a subagent definition may hold tools that you never listed. For in-process teammates, Claude Code supplies `SendMessage`, plus `TaskCreate`, `TaskGet`, `TaskList`, and `TaskUpdate` if the session has the Task tools. A definition with persistent memory turned on brings Read, Write, and Edit too. Apart from those additions, the teammate, a separate Claude Code instance working for the lead session, is confined to whatever appears in the definition's `tools` list.